**I assumed that leaving a skill out of the `skills` list fully locks it away in my Claude Agent SDK session. Right?**

Only partly. With a restricted `skills` list, the model doesn't see the unlisted skills, and the Skill tool rejects attempts to invoke them. Three paths remain open, though. The skill's files are still on disk, so they can be reached through the Read and Bash tools. Subagents aren't restricted by the list. And dispatch by name still works: a prompt that starts with `/<name>` runs a user-invocable skill even when the list omits it. The option controls which skills Claude can invoke in the main conversation; it doesn't remove the files or close those other routes.